**I heard that candidates found through Skillfully's simulations are ten times more likely to end up as full-time hires. Is that right?**

That matches the figure in Anthropic's case study on Skillfully, the recruiting company that runs Claude-powered job simulations. According to the case study, candidates whom Skillfully identified on the basis of demonstrated skills were 10x more likely to convert to full-time hires than candidates found through conventional resume-driven methods. The comparison group matters: the number measures skills-based identification against traditional resume-driven methods. It is the result the case study reports for Skillfully's candidates, so it should be cited as the case study's claim.